Before adapting the email-agent demo from anthropics/claude-agent-sdk-demos for a logistics company, Amara, a software architect, has to explain to her team which part talks to the mailbox, which talks to Claude and where their own TypeScript goes.

This Claude Agent SDK demo has four layers. The code layer holds listeners, TypeScript files that respond to email events, such as a Finance Labeler, a Newsletter Archiver and a Priority Detector. The SDK layer holds ListenersManager and ListenerContext. The AI layer consists of Claude subagents. The email layer has the IMAP Manager and a database.

A new email reaches ListenersManager, which passes it to listeners, and they act through ListenerContext. ListenerContext routes `callAgent()` to the subagents, which return structured output. It sends `addLabel()` and archive operations to the IMAP Manager and `updateEmailFlags()` to the database. The finance example marks its `callAgent()` option "when callAgent is implemented".